Owen administers Claude for a chain of car dealerships. He has registered the company's OAuth server and now has to say which services Claude may call with the tokens it receives, including several regional subdomains.

That is the second step of Claude Tag's **Connect an authorization server** dialog, available to an organization Owner or an admin with full Claude Tag management permission.

1. Optionally enter a **Resource**, the API the token should be scoped to, as an absolute URI such as `https://api.example.com`.
2. Optionally enter a **Scope**, the space-separated scopes to request.
3. In **Allowed API hosts**, add the hosts Claude may call, such as `api.example.com`. A wildcard as the leftmost label matches any subdomain, which covers Owen's regions.
4. Choose a bundle from **Access bundle**, or click **New bundle** if shown, enter a **Bundle name**, and click **Create bundle**.
5. Click **Connect server**.